`AADSTS53000` and `AADSTS530003` are similar-looking Microsoft Entra error codes that concern devices. For Claude's Microsoft 365 connector, `AADSTS53000` means a Conditional Access policy requires a compliant device, while `AADSTS530003` means a policy requires a managed device. The remedy is the same for both: the member reconnects Microsoft 365 from a device that meets the policy. The connector's server-side requests carry the device recorded when the member connected.